Three kinds of requirement can gate the installation of an MCPB bundle (a local stdio MCP server packaged with its runtime) under manifest schema v0.4. An outdated host is blocked by a semver range such as `"claude_desktop": ">=1.0.0"`. Operating systems are limited by `platforms`, an allowlist drawn from `"darwin"`, `"win32"` and `"linux"`. Runtime versions are demanded through `runtimes`, for example `{"python": ">=3.11"}` or `{"node": ">=20"}`. The three keys sit together in the manifest's optional `compatibility` block.